Dana runs paid search for a small furniture retailer. Her campaigns live on both Google and Bing, and she already uses Claude for planning. She wonders whether she can work on those campaigns from Claude itself instead of describing them secondhand.

Adspirer Search Ads covers this case. It is a Claude plugin made by Adspirer, and it runs search campaigns on Google Ads and on Microsoft Advertising, the platform also known as Bing Ads. The plugin does its work through Adspirer's hosted Search Ads MCP server, so the campaigns are run from Claude by way of a server that Adspirer operates. Dana can add the plugin from its Claude marketplace page with the "Add to Claude" button, then use its `/setup` command to connect her Google Ads and Microsoft Advertising accounts to Adspirer.